**Q: I found a long list of Claude Desktop settings and added several to our device profile, but after users sign in to Claude for Government they seem to do nothing. Surely the managed profile wins?**

For most keys it does not. Once Claude Desktop loads a user's configuration from Claude for Government, it ignores the profile's value for most keys other than the required connection keys (`bootstrapUrl`, `disableDeploymentModeChooser`, and `deploymentMode`). That holds even for a key that has no matching setting on the Config page in the Claude for Government portal, so the absence of a portal setting does not hand control back to the profile. Add an extra key in only two cases: the Claude for Government documentation tells you to, or the Claude Desktop configuration reference labels the key **MDM only**.